`GET /api/oauth/usage` is the endpoint that an LLM gateway serves so that Claude Desktop can show users their own limits under **Settings > Usage**. The path sits under the gateway's base URL, so a base URL of `https://llm-gateway.example.corp/claude` gives this address:

```
https://llm-gateway.example.corp/claude/api/oauth/usage
```

A Claude apps gateway that sets a spend limit needs no further setup, and any other gateway has to answer this request itself. Claude Desktop doesn't request the limits when users authenticate with a static API key or the `x-api-key` auth scheme.